"Engineers, agents, and Black Friday: what Shopify learned at peak," the December 3, 2026 webinar on claude.com featuring Shopify's Farhan Thawar, lists four things attendees will learn. One is how to break your systems on purpose, months before your customers can. Another is how to keep engineers and agents merging through a deploy freeze without putting the peak at risk.